**Session thread: a definition**

"Session thread" is the Claude Managed Agents (beta) term for the context-isolated event stream in which one agent runs. Every agent in a multiagent session gets its own, along with its own conversation history. The isolation covers context only. The sandbox, the filesystem, and the vault credentials are common to all agents in the session, so a subagent works on the same files as the agent that delegated to it while holding a separate conversation.